An agency prototypes a kitchen-design assistant on Claude Fable 5.2, then sells it to a cabinet maker that has its own, unrelated account. Saved customer conversations move over too. They resume without any error, so the buyer assumes that the model still sees its earlier reasoning.

It doesn't. Thinking blocks, the parts of a response that hold the model's reasoning, are bound to an account. Blocks that Claude Fable 5.2 and Claude Mythos 5.2 produce work only in the account that produced them or in an account linked to it. When any other account sends one, the API drops the block before the model receives it, and the request still succeeds.

To keep that reasoning usable, old conversations must continue from the agency's account or a linked one. Otherwise the buyer should expect the blocks to be removed.